After cancelling a paused helper, a language-exchange app shows a spinner until the helper sends a closing remark. The remark never arrives, and the spinner turns forever. The helper had been waiting for a moderator to approve merging two practice groups.

That helper is a child thread in a Claude Managed Agents multiagent session (beta), blocked on `requires_action` because a tool call awaits the client. When `user.interrupt` reaches a thread in this state, the model is not sampled, so the helper writes nothing. The server closes each pending tool call with an error tool result and directly re-emits `session.thread_status_idle` with `stop_reason: end_turn`.

The spinner should end on that idle event instead of on a message from the agent. This applies to ordinary child threads; a dynamic workflow run's thread follows the separate rules for interrupting while runs are open.